**Why a new prompt no longer hides the one you're reading in Claude Code**

Reading a permission request in Claude Code used to be interrupted when a newer request covered it. Release 2.1.287 stopped that by changing the order of the queue, although any prompt that carries a countdown continues to appear on top. For all the others, waiting permission prompts are now presented with the oldest first.